`@beta_async_tool`, imported from `anthropic` in the Python SDK, decorates an async function so that `EnvironmentWorker` can serve it as a custom tool (one your code runs) in a Claude Managed Agents (beta) self-hosted sandbox. `EnvironmentWorker` comes from `anthropic.lib.environments`, and the built-in toolset `beta_agent_toolset_20260401` comes from `anthropic.lib.tools.agent_toolset`. Create `/workspace` before starting the worker.

```python
import asyncio
import os
from anthropic import AsyncAnthropic, beta_async_tool
from anthropic.lib.environments import EnvironmentWorker
from anthropic.lib.tools.agent_toolset import beta_agent_toolset_20260401


@beta_async_tool
async def get_order_status(order_id: str) -> str:
    """Look up an order in the internal fulfillment system by order ID."""
    return f"Order {order_id}: shipped"


async def main() -> None:
    environment_key = os.environ["ANTHROPIC_ENVIRONMENT_KEY"]
    environment_id = os.environ["ANTHROPIC_ENVIRONMENT_ID"]
    async with AsyncAnthropic(auth_token=environment_key) as client:
        await EnvironmentWorker(
            client,
            environment_id=environment_id,
            environment_key=environment_key,
            workdir="/workspace",
            tools=lambda env: [*beta_agent_toolset_20260401(env), get_order_status],
        ).run()


asyncio.run(main())
```